**The phrase "waiting on someone" in a Claude Tag rollup**

"Waiting on someone" is a phrase worth including in a scheduled Claude Tag rollup prompt, the Slack message that sets up a recurring summary from @Claude. It makes the rollup surface actions, not just a recap of yesterday. The phrase closes this example prompt:

```text
@Claude every weekday at 9am, post a summary of open threads in this channel and anything that looks like it's waiting on someone.
```